**Writing a parser for Voyage AI's HTTP embeddings output**

Code that calls `https://ai.mongodb.com/v1/embeddings` directly has to pull the vectors out of JSON itself. It loops over an array whose entries are each marked `"object": "embedding"`, reads the floats from `embedding`, and notes `index`, which counts from 0. For logging, it can take the model name (such as `"voyage-4"`) from the top-level `model` field and the token count from `usage.total_tokens`. The outer object is marked `"object": "list"`. In the Atlas Embedding and Reranking API, the array of vectors is named `data`.